**Why an estimated tax summary lists all of its assumptions**

An accountant who receives a quarterly tax estimate corrects it by changing its inputs, and a missing input forces them to rebuild the calculation. To prevent that, the document needs a header showing the tax year and an Assumptions section that names each lever: which bracket rate was used, what business structure was assumed, that state taxes were left out, that half of self-employment tax is deductible, and which deductions went unapplied. Anthropic's `tax-season-organizer` skill, in the small-business plugin of the knowledge-work-plugins GitHub repository, makes both of these requirements fixed rules for Claude.